**Sync from GitHub: steps for a github.com plugin marketplace**

**Sync from GitHub** adds a plugin marketplace from a private or internal github.com repository to a claude.ai organization.

1. Open **Plugins & skills** or **Plugins** in **Organization settings**.
2. Select **Add** (on **Plugins & skills**) or **Add plugins** (on **Plugins**), then **Sync from GitHub**.
3. If **Connect to GitHub** appears, select it and authorize.
4. Choose the repository.
5. Confirm that **Sync automatically** is on.
6. Pick the **Default access** for the plugins.
7. Select **Create**.